A contractor sent Hassan a finished script for screening agent traffic, along with a helper program that it calls. Hassan copied both to the server and was about to run a quick trial before looking inside.

The order should be reversed. The script is a request hook for Claude Code's self-hosted Agent Proxy, the `request` executable that can block or answer requests. It sees each session's `Authorization` and bodies and can read the proxy's own files, its key included. Read it before its first run, test runs included: the whole installed `request` file, or in Kubernetes the ConfigMap's `request` data, and any file it runs, such as the contractor's helper. Check it against the rules for a request hook, which include failing closed with `|| exit 1` on every read and command. Then test it.